The solo developer of a genealogy app wants something to screen her research agent's tool calls, but she worries that screening each one will add a line to her bill. She is considering a keyword blocklist instead.

The `auto` permission policy in Claude Managed Agents (beta) does that screening on the server. For every tool call, the server settles on one of three results: allow it, deny it, or ask you. On Anthropic-hosted Claude Managed Agents, those checks aren't billed.

She sets it on the agent toolset in the agent's `tools` array, shown here in Python:

```python
tools = [
    {
        "type": "agent_toolset_20260401",
        "default_config": {
            "permission_policy": {"type": "auto"},
        },
    },
]
```

`auto` can run a call without approval. Any tool whose calls a person must approve every time needs `always_ask` instead.